**When an exit code is not enough for a Claude Code hook**

Changing a tool's parameters before it runs takes more than an exit code, and Claude Code provides the `updatedInput` field for it. A hook that wants to tell Claude why it acted fills in `reason`. The verdict itself (approve, block, allow or deny) goes in `decision`, while a Stop hook can set `continue` to force Claude to keep going. All four are fields of the structured JSON that hooks may return.